**Picking up stopped work in Claude Code without starting over**

Pressing `x`, pressing Ctrl+X Ctrl+K, or clicking the Stop button on a task used to mean that Claude had to begin the stopped work again. On January 6, 2027, Claude Code 2.1.361 gave Claude the ability to resume it. The condition is one further message from the user, after which a background agent that was running when stopped can be resumed.